The "skipped" list in a Claude API cost-optimization report holds levers that cannot ship on the user's platform, each with its availability reason. Levers move there before sizing, because one that the target platform doesn't support isn't worth ranking. The check is needed since first-party Claude API availability can't be assumed for Bedrock, Vertex, Foundry, Claude Platform on AWS, or Claude Models on Google Cloud (Anthropic managed).